When his scan stops, a web agency developer reads the notice Claude Code prints and sees that it offers a path to a script for picking the run back up. He expects Claude to use it, and is surprised when the resumed call leaves it out.

The omission is deliberate. The recipe behind `/claude-security continue the scan`, part of the Claude Security plugin for Claude Code, tells Claude never to pass `scriptPath` on the resumed `Workflow` call, even though a notice offers it. Passing `scriptPath` runs the session's copy of the script, not the plugin's own.

Claude instead repeats the call with the original `name` and `args`, adding the stopped call's Run ID:

```
resumeFromRunId: "<its Run ID>"
```